**Q: Can a one-turn system message hold an image, or carry `cache_control`? Terse answer is fine.**

No to both. On the Claude API, a turn-scoped system message, meaning one that is cleared at the next user message, carries `text` content only and takes no `cache_control` marker:

```json
{"role": "system", "clear_at": "next_user_message", "content": "Summarize the test failures briefly."}
```

Put the prompt-cache breakpoint on the user turn before it, which in a tool loop is typically the message with the `tool_result` blocks. If your code automatically marks the final message for caching, have it step back one message when the final one is turn-scoped. The feature requires the beta `mid-conversation-system-clear-at-2026-08-21`.